**Q: How are the permissions for skills and skill categories laid out in Zoom Contact Center? I need to create them, edit them and list them.**

The granular OAuth scopes reference in the partner-built Zoom plugin for Claude (Anthropic's knowledge-work-plugins repository) treats them as two resources, `skill` and `skill_category`. Each has read, write, update and delete `:admin` scopes. Create a skill category uses `contact_center:write:skill_category:admin`, for example, and Update a skill uses `contact_center:update:skill:admin`.

Listing has separate scopes:

- List skills uses `contact_center:read:list_skills:admin`.
- List skill categories uses `contact_center:read:list_skill_categories:admin`.
- List users of a skill uses `contact_center:read:list_skill_users:admin`.

The plain read scopes, such as `contact_center:read:skill:admin`, are listed for the Get endpoints that fetch one item.